**Why a tool call was denied in a non-interactive run**

When Claude Code denies a tool call during `claude -p`, one explanation is that the call needed approval and nothing supplied it. A `PermissionRequest` hook or a `--permission-prompt-tool` can be the thing that approves; without some approver, the call is refused. This behavior belongs to Manual mode. On v2.1.302 and later versions of Claude Code, Manual mode is where `claude -p` begins if no permission mode has been set by anything.